The modified-block error and the prefix check error are separate Claude API failures, although both concern thinking blocks. The first is a 400 `invalid_request_error` saying that `thinking` or `redacted_thinking` blocks "must remain as they were in the original response." The second says that a block is bound to a different conversation. Setting `prefix_mismatch_behavior` might not clear the modified-block error.